After moving its outbound traffic behind a new internal proxy, a garden-design service starts getting 404 whenever it tries to follow a subagent's output live. The thread ID was copied from a working request, so the developer suspects the thread was deleted.

A 404 on a Claude Managed Agents stream URL has two explanations: the path or an ID is wrong, or the request carries no managed-agents beta header. The thread endpoints are beta-gated, so without that header they do not exist, and the response looks like a missing resource.

Here the first thing to check is whether the proxy forwards the managed-agents beta header. If the header is intact, the session ID, thread ID and path come next. The valid forms are `GET /v1/sessions/{id}/events/stream` for the session and `GET /v1/sessions/{sid}/threads/{tid}/stream` for a thread.